A 3D-printing service runs its agent stack with Docker Compose, plus a few workers on machines beside the printers. An engineer is scripting how those extra workers wind down before an upgrade and has the public Anthropic address in the draft.

That address is wrong for self-hosted Claude Managed Agents. Workers outside the Compose stack, or outside the sandbox chart on Kubernetes, need each of their sessions stopped gracefully. Those requests go to the company's own server, not to `api.anthropic.com`.

The step comes after clients have stopped sending messages and `ant beta:sessions list --status running` shows no running session. Once the stop requests are sent, the script waits until no work item is `stopping`. Only then does the upgrade move on toward stopping the sandboxes.